**Worked example: tracing a quiet agent on claude-opus-5-6**

A Python agent with a `read_file` tool is asked, "Find out why app.py fails at startup." Each step calls `client.beta.messages.create` with `model="claude-opus-5-6"`, `max_tokens=16000`, `tools`, `messages`, `thinking={"type": "adaptive", "display": "updates"}` and `betas=["thinking-display-updates-2026-08-18", "mid-conversation-system-clear-at-2026-08-21"]`.

The loop tracks `quiet_steps` (consecutive steps with nothing visible) and `reminders` (update requests sent), with `QUIET_LIMIT = 5` and `MAX_REMINDERS = 3`. Every step appends the assistant response, exits unless `stop_reason` is `"tool_use"`, and adds the `tool_result` blocks as a user message before touching the counters.

Suppose a hypothetical run goes as follows.

- **Steps 1 to 4:** only `tool_use` blocks and empty thinking come back, so `quiet_steps` climbs to 4.
- **Step 5:** silence again brings it to 5. Since `reminders` is under 3, the loop adds a turn-scoped system message after the tool results, one with `"clear_at": "next_user_message"` whose instruction lasts until the next user message. It reads, "The user hasn't heard from you in a while: say in a few words what you're doing, then continue." Now `quiet_steps` is 0 and `reminders` is 1.
- **Step 6:** a `thinking` block has non-empty `block.thinking`, which counts as speech just as non-empty `block.text` would. Both counters return to 0.

Had the silence continued, reminders would have followed steps 10 and 15 and then stopped.

The same beta pattern also supports claude-opus-5-5, claude-sonnet-5-6, claude-sonnet-5-5, claude-fable-5-2, claude-fable-5-1, claude-fable-5, claude-mythos-5-2 and claude-mythos-5-1. It is ZDR (zero data retention) eligible, subject to restrictions on Covered Models.